**Q: I keep mixing up which date goes first when I count the days between two dates, especially when I jump between warehouses. Is there a cheat sheet?**

There is one in the SQL dialect reference of the data-context-extractor skill, part of Anthropic's knowledge-work-plugins repository:

```
BigQuery               DATE_DIFF(end_date, start_date, DAY)
Snowflake              DATEDIFF(DAY, start_date, end_date)
PostgreSQL/Redshift    DATE_PART('day', end_date - start_date)
Databricks/Spark SQL   DATEDIFF(end_date, start_date)
MySQL                  DATEDIFF(end_date, start_date)
```

Snowflake is the one to watch: it takes the unit first and puts the start date before the end date. Every other form leads with the end date. BigQuery spells the function with an underscore, `DATE_DIFF`, and passes `DAY` last. Databricks/Spark SQL and MySQL use an identical two-argument call, and PostgreSQL/Redshift subtracts the dates inside `DATE_PART`.